A wedding photographer is retiring an old chat bot and wants its saved credential off his machine. He remembers only the command he used to set it up.

That command also removes the credential. In the Telegram plugin from Anthropic's claude-plugins-official repository, the `/telegram:configure` skill dispatches on its argument in three ways:

```
/telegram:configure
/telegram:configure <token>
/telegram:configure clear
```

Run with no arguments, it shows status and guidance. Given a token, it saves the bot token. Given `clear`, it removes the token by deleting the `TELEGRAM_BOT_TOKEN=` line from the `.env` file in the state directory. If that is the only line, the whole file is deleted. The photographer runs the third form. The server reads `.env` once at boot, so the change needs a session restart or `/reload-plugins`.